**Q: I had the impression that KPMG only uses Claude for tax work and nothing on the security side. Is that right?**

No, KPMG's use extends to cybersecurity as well. In an interview published by Anthropic on November 23, 2026, Todd Lohr, KPMG US Vice Chair and Head of Client Technology & Innovation, said that KPMG had built frontier AI cybersecurity services. He described two steps. KPMG was using Claude Mythos to look at vulnerabilities across the enterprise, and it was then using AI to quickly patch those vulnerabilities and secure the enterprise against them.

Lohr named Claude Mythos specifically for finding vulnerabilities, while for patching and securing he referred to AI in general. Earlier in the interview he also called this an area where KPMG was investing heavily alongside partners like Anthropic.